Ten town pages with the same text and only the place name swapped count as duplicate content: search engines discount them, and AI assistants come away with nothing new. For that reason a small business should either build pages that are truly local or skip location pages entirely. That either-or rule, and the claim behind it, come from content_rewrite.md, a reference in the seo-ai-visibility skill of Anthropic's small-business plugin.